A skill reference is one entry in the `skills` array of a Claude Managed Agents (beta) agent, and it has three fields: `type`, `skill_id` and the optional `version`. What `skill_id` holds depends on `type`. For `"anthropic"` it is the name of a pre-built skill, such as `"xlsx"`, `"docx"`, `"pptx"` or `"pdf"`. For `"custom"` it is the ID that the Skills API gave a skill your organization created.

```json
[
  { "type": "anthropic", "skill_id": "pdf" },
  { "type": "custom", "skill_id": "skill_abc123", "version": "latest" }
]
```